Before opening her first pull request to the Anthropic SDK for Rust, a computer science student wants to catch the smaller things a reviewer would raise even though her code compiles. REVIEW.md in Anthropic's anthropic-sdk-rust repository includes these items among its rules for hand-written code, each reported as Important:

- code outside a feature that names what the feature brings
- a doc block marked `ignore`
- a helper that a `match`, a standard trait or a generated method already covers
- a `From` that can fail or drops data unsaid
- a new `macro_rules!` in `src`
- an error type with a variant that the function cannot return

Her branch trips two of them. She had marked a documentation example `ignore`, and she had written a conversion with `From` that left out a field without saying so. She fixes both before asking for review.